A 400 error awaits code written for Claude Opus 4.8 that disables thinking at the two highest effort levels, `xhigh` and `max`, once it targets Claude Opus 5. The failing setting is:

```
thinking: {"type": "disabled"}
```

The cause is a rule in Claude Opus 5: the model has thinking on by default and allows it to be switched off only when effort is `high` or lower, meaning `low`, `medium` or `high`.